**Lab exercise: repair a Claude Managed Agents event handler (TypeScript SDK, `client.beta`)**

A first draft of a client has four defects. It sends its message and then opens the stream. It ends its status cases with a plain `break`. It approves every paused tool call. It handles only `agent.message`. Work out a fix for each before reading on.

**Order.** Events that occur before a stream opens are not delivered on it. Call `stream` first and `send` second.

**Exit.** A plain `break` inside `switch (event.type)` leaves only the `switch`. Label the `for await` statement and use `break loop`.

**Approval.** A `user.tool_confirmation` event names the paused call with `tool_use_id: event.id` and carries a `result` of `"allow"` or `"deny"`. The decision belongs to an `approve()` function that you write, backed by a person or a rule. It denies when nobody is watching the run, and blanket approval is never acceptable.

**Coverage.** A typical handler covers six event types, as below. For `agent.custom_tool_use`, `evaluated_permission` decides whether the tool is run; this solution only logs the call.

```typescript
const stream = await client.beta.sessions.events.stream(session.id);
await client.beta.sessions.events.send(session.id, {
  events: [{ type: "user.message", content: [{ type: "text", text: "Review the auth module" }] }],
});

loop: for await (const event of stream) {
  switch (event.type) {
    case "agent.message":
      for (const block of event.content) {
        if (block.type === "text") process.stdout.write(block.text);
      }
      break;
    case "agent.custom_tool_use":
      console.log(event.name, JSON.stringify(event.input));
      break;
    case "agent.tool_use":
    case "agent.mcp_tool_use":
      if (event.evaluated_permission === "ask") {
        await client.beta.sessions.events.send(session.id, {
          events: [
            {
              type: "user.tool_confirmation",
              tool_use_id: event.id,
              result: (await approve(event)) ? "allow" : "deny",
            },
          ],
        });
      }
      break;
    case "session.status_idle":
      if (event.stop_reason.type !== "requires_action") break loop;
      break;
    case "session.status_terminated":
      break loop;
  }
}
```